**Q: I ran into the odd phrase "concept <> entity ambiguity" in a discussion of Anthropic's analytics agents. What does it mean in practice?**

The term comes from Anthropic's article "How Anthropic enables self-service data analytics with Claude" (June 3, 2026). It describes an analytics agent that faces hundreds of viable options in a data model, out of potentially millions of fields, and is unable to choose the fields that best answer a user's question. The authors illustrate it with counting active users. The result depends on which actions count as being "active", whether fraudulent users are included, and which lookback window is used. It is one of three failure modes they identify, alongside data staleness and retrieval failure.